# Case study: two rows from a spam-filter eval on Claude

A team evaluates a Claude-based spam filter with the `/claude-api build-eval` layout and tracks precision, recall and specificity. Two excerpts from `results.jsonl` follow, with `stop_reason`, `model` and `usage` left off for space, although real rows include them.

```json
{"prompt_id": "m07", "prompt": "Is this spam? 'You won a free cruise, reply YES'", "tags": ["promotional", "easy", "sms"], "status": "ok", "grade": {"precision": 1.0, "recall": 1.0, "specificity": 0.0}}
{"prompt_id": "m19", "prompt": "Is this spam? 'Your invoice is attached'", "tags": ["transactional", "hard", "email"], "status": "truncated", "grade": {"precision": 0.0, "recall": 0.0, "specificity": 0.0}}
```

**Placement.** Row `m07` lands under the header "promotional" and `m19` under "transactional", because the first tag groups the eval table. The team wanted results by message type above all. Had difficulty mattered more, "easy" and "hard" would lead the lists. Later tags show as chips beside the prompt in the eval and transcript views.

**Scores.** Per-case scores are read from `grade` and from no other field. It accepts a bool, a number or a `{metric_id: number}` dict, optionally accompanied by `explanation: {metric_id: str}` for judge rubrics. With three metrics declared in `_state.json`, the dict is mandatory and every id is populated on every case. Writing `"grade": true` would leave dashes in all three columns.

**The clipped response.** The answer to `m19` hit `max_tokens`, hence its `truncated` status. Its zeros do not pull the averages down: the report counts the row among the truncated ones and omits it from the means, so an unfinished answer is not scored as a wrong one.